**Auditing a Docker Compose host for leftovers of a Claude Enterprise MCP tunnel**

You inherit a host where someone began removing a Claude Enterprise MCP tunnel and may not have finished. Until the tunnel is removed, its stack keeps running and its tokens and certificate authority (CA) stay on the host. Removal is permanent, so confirm that the whole tunnel is meant to go. Then work from the install's deployment directory.

**Are containers still up?** Once an Owner has removed the connectors, stop the tunnel client and remove the containers:

```bash
docker compose stop tunnel-client && docker compose down
```

**Are there other projects from this directory?** Run `docker compose ls -a`. For each other project it shows from this directory, repeat the stop command with the project name in both places:

```bash
docker compose -p <name> stop tunnel-client && docker compose -p <name> down
```

**Is anything still scheduled?** A daily renewal of this install has to be removed from the host's schedule.

**Is `data/` still there?** After an Owner has archived the tunnel, delete it, so that a new install doesn't use the CA again. Give the full path, which protects other directories with the same name:

```bash
sudo rm -r /path/to/mcp-tunnel/data
```

**Is this the only install?** The credentials must be deleted on every install, using each one's own cluster context, name and directory. Cleaning this host does not cover the others.

**Do backups exist?** Delete any backup of these credentials once no install uses the CA.